**A bill that came in higher than planned**

An independent consultant runs Claude Code with an API key and leaves one session open for days across several client tasks. He expected something to stop him if he used too much. Nothing did, and his bill is larger than he planned.

API key sign-in (Console, Bedrock, Vertex or Microsoft Foundry) has no usage cap; the account is charged per token for what it uses. To watch spending, he runs this command, which shows the current session's token and dollar usage under API billing:

```text
/cost
```

His Console or cloud-provider dashboard is the other place to check. Unexpectedly high numbers almost always trace back to very long sessions that were never cleared, since every earlier message is resent on each turn. Running `/clear` between tasks addresses that, though it cannot be undone.